# Agent File or Session Call: Comparing Where Linear Bridge Changes Go

In the Linear × Claude Managed Agents quickstart (anthropics/claude-quickstarts, `managed-agents/linear`), some changes alter the agent's definition and others alter what a session receives when it is created. Three extensions show the difference.

| Extension | Purpose | Where it is set | Shape |
|---|---|---|---|
| Multiagent | A coordinator with a subagent roster | `agents/linear-assistant.md` | `multiagent: {type: coordinator, agents: [./<other>.md]}` |
| GitHub repo | A repository mounted into the session container | `sessions.create` | `resources: [{type: "github_repository", ...}]` |
| Memory store | Cross-session persistence | `memory_stores/<name>.yaml`, then `sessions.create` | `resources: [{type: "memory_store", ...}]` |

**Agent-side changes** are published with the `ant` CLI. Once `agents/linear-assistant.md` has been edited, running `ant apply --yes` with no directory arguments turns the edit into a new agent version. For the multiagent setting, `ant apply` also resolves the subagent's file path and pins its version.

**Session-side changes** are made in `src/agent.ts`. The GitHub mount is an entry of type `github_repository` in the `resources` list passed to `sessions.create`.

**The memory store** involves both a file and the session. Its YAML file has to be added and applied first. The store's ID is then taken from `claude-lock.json`, the file where `ant apply` records created resources, and supplied in the `memory_store` entry of `resources`.